The "Session Join Pattern" is a Flutter example in the Video SDK skill of the Zoom plugin, which lives under `partner-built/zoom-plugin` in the GitHub repository anthropics/knowledge-work-plugins. It lays out a flow of four steps. First, the backend signs the Video SDK session token. Second, the app creates a `JoinSessionConfig`. Third, the app calls `joinSession`. Fourth, the UI reacts to session and user event callbacks.